Sam is estimating how much work it takes to let Claude operate a legacy accounting program, and needs the list of mouse, keyboard and screen actions to wire up.

For the beta computer toolset in the Anthropic TypeScript SDK, a subclass of `BetaAbstractComputerToolset20260801` can override these tools: `key`, `hold_key`, `type`, `cursor_position`, `mouse_move`, `left_mouse_down`, `left_mouse_up`, `left_click`, `left_click_drag`, `right_click`, `middle_click`, `double_click`, `triple_click`, `scroll`, `wait`, `screenshot` and `zoom`. Sam overrides only those the backend supports. The method for `type` is named `type_`.

The `input` argument holds what the model sent. Its type follows the pattern `BetaComputer<Tool>Input` and is imported from `@anthropic-ai/sdk/resources/beta`. The doc comment on that type is the tool's contract, so Sam reads it before implementing.

```ts
protected override async type_(ctx: BetaToolsetCallContext, input: BetaComputerTypeInput) {
  await this.backend.type(input.text);
}
```

Here `this.backend` is Sam's own connection to the desktop.